**After `next_message` returns in Ruby, am I supposed to add the assistant reply and tool output to the history?**

No, both are already there. In the beta tool runner of Anthropic's Ruby SDK, `next_message` advances one turn, and that turn's assistant message and tool result are appended to `runner.params[:messages]` before it returns.

```ruby
runner = client.beta.messages.tool_runner(
  model: Anthropic::Model::CLAUDE_OPUS_5_6,
  max_tokens: 1024,
  max_iterations: 10,
  tools: [GetWeather.new],
  messages: [{role: "user", content: "What's the weather in San Francisco?"}]
)

message = runner.next_message
puts message.content

runner.run_until_finished
```

`run_until_finished` completes the remaining turns. Reassigning `runner.params[:messages]` takes over the message history only when done inside an `each_message` or `each_streaming` block.